**Q: Claude won't build or launch my iOS app in the simulator pane. I have sandboxing turned on. Is that related?**

Very likely. In Claude Code Desktop on macOS, where the iOS Simulator pane is in public beta, Claude's simulator tools refuse three actions when both Bash sandboxing and strict sandbox mode are on: building the app, running it, and opening a URL on the simulated device. This applies whether those two options are turned on in your user, project, or local settings.

The reason is where those actions execute. Each of them would run on your Mac outside the sandbox, so the tools block them while strict sandbox mode is on. Check your settings files for both options being enabled.